`program_error` leaves the cause open when it ends a dynamic workflow run in Claude Managed Agents (beta): the workflow's own code may have failed, or something the session depends on may have. A failure of the model, an MCP server or credentials arrives as `session.error` on the stream of the failing thread. That event doesn't end the run by itself. The run ends with `program_error` only if the failure makes one of its threads fail and the workflow lets that end the run.